The embedded text watermark is an imperceptible signal that a supported Claude model weaves directly into the text it generates. Readers won't see it, and it leaves the meaning, quality, and readability of the response unchanged. Since the watermark is part of the text, it travels along when the text is copied and pasted somewhere else. It may also persist through some editing, although heavily edited, paraphrased, or translated text may no longer carry a detectable mark.